**My review request for connector sign-up fails in the Claude Console. What am I missing?** I'm working in the workspace our team created for this project.

**Answer:** Check the workspace first: a request made from anywhere other than your organization's default workspace fails. Switch to the default workspace, open the **Settings** tab of the OAuth app that your live server uses, and click **Submit for review** under **Connectors**.

The **Submit connectors for review** dialog box then opens. Pick the connectors to include, up to 10, each with a server that uses this app's client ID, and click **Submit for review** there too. Anthropic's review comes before it turns on the **Continue with Claude** dialog box, part of the signing in with Claude beta.